# Mouse, Human and Other Species: Gene Name Patterns Compared

Three quality control metrics for single-cell RNA-seq depend on recognizing genes by name: the percentages of a cell's counts that come from mitochondrial, ribosomal protein and hemoglobin genes. The single-cell-rna-qc skill in Anthropic's bio-research plugin (knowledge-work-plugins repository) includes scverse QC guidelines that list the name patterns for two species.

| Gene group | Mouse (Mus musculus) | Human (Homo sapiens) |
|---|---|---|
| Mitochondrial | `mt-*` (lowercase) | `MT-*` (uppercase) |
| Ribosomal | `Rpl*`, `Rps*` (capitalized first letter) | `RPL*`, `RPS*` (all uppercase) |
| Hemoglobin | `Hb*`, but not `Hbp1` | `HB*`, but not `HBP1` |

The letters are the same in both columns, and only the capitalization differs. Human patterns are written entirely in capitals. Mouse patterns follow two styles: the mitochondrial prefix is fully lowercase, while the ribosomal and hemoglobin prefixes begin with one capital letter. A mitochondrial gene written `mt-Nd1` or `mt-Co1` in mouse appears as `MT-ND1` or `MT-CO1` in human.

Each species has one exception in the hemoglobin row. `Hbp1` in mouse and `HBP1` in human begin with the hemoglobin prefix, yet the guidelines leave them out of the hemoglobin set. The regular expressions that the guidelines give for these genes carry the exclusion:

```
^Hb[^(p)]
^HB[^(P)]
```

No patterns are listed for organisms beyond these two. For any other species, the guidelines say to adjust the gene name patterns in the skill's script so that they match that organism's gene nomenclature, and to consult Ensembl or the reference annotation to find the correct prefixes.